Which endings should halt an agent, and which can be shown to the user? The developer of a public library's catalogue assistant asks this after seeing a declined request in one log and a cut-off book summary in another.

In a streaming loop over the Claude TypeScript SDK's beta tool runner, the answer depends on each turn's `stop_reason`, read after `finalMessage()`. Stop on `refusal`, since a refusal can cut a tool call off mid-input and that turn's tools should never run. Stop on `schema_enforcement_failed` too. A plain text answer with no tool call that hits `max_tokens` needs no handling: the runner returns the truncated text as the final message.

```typescript
for await (const messageStream of runner) {
  const message = await messageStream.finalMessage();
  if (message.stop_reason === "refusal") break;
  if ((message.stop_reason as string) === "schema_enforcement_failed") {
    throw new Error("output never matched the schema");
  }
}
```

Turns that carry a tool call should also stop on anything but `tool_use` or `pause_turn`.